**`--debug` alongside the two error-output flags**

`--debug` makes the `ant` CLI print the full HTTP request and response of a Claude API call to stderr. Two related flags act on error responses: `--format-error` sets their output format, as `--format` does for normal responses, and `--transform-error` reshapes them with a GJSON path, as `--transform` does.

```bash
ant models retrieve --model-id claude-opus-5-6 --debug --format-error yaml
```